Of the two helpers `stream.text` and `stream.accumulated_message` in the Anthropic Ruby SDK, `stream.text` goes first. Both belong to the stream returned by `client.messages.stream` for a Claude API request. The first yields text as it arrives; the second waits for the end and returns the whole message. By the time the second has returned, the stream is consumed, and a consumed stream gives `stream.text` nothing to yield.

```ruby
stream = client.messages.stream(
  model: :"claude-opus-5-6",
  max_tokens: 64000,
  messages: [{ role: "user", content: "Write a haiku" }]
)

stream.text.each { |text| print(text) }  # first
message = stream.accumulated_message     # second
```